Players of a strategy board game ask a companion app about the rules, and each question is sent along with the full 50KB rulebook. The developer has been trimming the rulebook by hand to save money and would prefer the smallest possible code change.

Automatic prompt caching on the Claude API is the simplest way to reuse repeated context at a lower price. In the Python SDK, it takes one top-level argument, `cache_control={"type": "ephemeral"}`, passed to `client.messages.create(...)`. The API then caches the last cacheable block, so the developer does not pick one. The rulebook stays whole in `system`:

```python
response = client.messages.create(
    model="claude-opus-5-6",
    max_tokens=16000,
    cache_control={"type": "ephemeral"},
    system=large_document_text,  # the 50KB rulebook
    messages=[{"role": "user", "content": "Summarize the key points"}]
)
```

The first request gets no discount, and subsequent requests pay much less for the cached portion.